**Inheriting an agent that a teammate built in the console**

Knowing the API's default policies doesn't tell you how a console-made agent treats approvals. The Amazon Bedrock console chooses its own permission policy values for Claude Managed Agents, which is in beta on Amazon Bedrock, so an agent created there has to be read back before you rely on its behavior. Look at every toolset separately, since each one holds its own policy. The field to inspect, also present in create and update responses, is `default_config.permission_policy`.